`Dictation error: Couldn’t connect to the speech service` and `Dictation error: WebSocket error:` are two messages that Claude Code voice dictation can show on a network behind a proxy. With either one, look for a certificate error, such as `unable to get local issuer certificate`. Such an error matches the case of dictation failing behind a TLS-inspecting proxy.